Noor is writing the maintenance plan for a fleet with two proxy machines and a dozen workers that host coding sessions. Her draft upgrades the workers on Monday and the proxies on Friday.

The order should be reversed. With Claude Code's self-hosted Agent Proxy, every copy of the proxy is updated first, and its runners, the workers in Noor's plan, are updated afterward. Both of her proxy copies need the new version before she touches a runner.

For each runner, the update has two parts:

1. Replace the runner with one that has the new Claude Code.
2. Check that the replacement uses the proxy.

Her plan should also warn the developers, because replacing a running runner interrupts its sessions. If the proxy's secrets file has an `identity:` entry, limiting its cloud access comes before any of these steps.